The first screenshot from a greenhouse grower's climate-control PC ends the run. Its developer, whose Python agent lets Claude (`claude-opus-5-6`) adjust vent schedules, had sent the raw capture and expected the library to shrink it on the way out.

Nothing in the library does that. The computer toolset class, `BetaAbstractComputerToolset20260801` (in beta in the Python and TypeScript SDKs), never reads or resizes an image. Whatever the driver returns goes on as it is, and the Claude API rejects an image over the model's limits, which ends the run. The driver, meaning the subclass that operates the desktop, has to scale every screenshot and every `zoom` image itself before returning a `BetaScreenshotResult`.

```python
def screenshot(
    self, context: BetaToolsetCallContext, input: BetaComputerScreenshotInput
) -> BetaScreenshotResult:
    # shrink() is your own function; display is your own desktop wrapper
    data = shrink(self.display.png_base64())
    return BetaScreenshotResult(data=data, media_type="image/png")
```

The `zoom` method needs the same scaling step.